A head of operations at a property management company wants evidence that an AI rollout is worth renewing. His first survey asked "Do you find it useful?" and returned vague praise he can't act on.

For Claude Cowork, the Claude product that carries out delegated multi-step tasks and hands back finished work, value measurement should be anchored on three questions:

- What new work is getting done that wasn't feasible before?
- What business outcome is tied to that new work?
- Where time is being reclaimed, what is it going toward?

The way to collect answers is recurring user surveys anchored to specific workflows. Instead of polling general sentiment, he would ask the leasing team about their renewal summaries and the maintenance team about their vendor reports, putting the three questions to each group and repeating the survey periodically.